A finance analyst wants Claude to pull figures from the company database and build monthly spreadsheets in the house style. She is unsure whether this is one setup job or two.

It is two, according to Anthropic's "Skills explained" guide (March 5, 2026). The Model Context Protocol (MCP), an open standard for linking AI assistants to external systems, connects Claude to data. A Skill, a folder of instructions, scripts and resources, teaches Claude what to do with that data. Getting Claude access to the database or the Excel files in the first place is MCP's job. Procedures such as "when querying our database, always filter by date range first" or "format Excel reports with these specific formulas" go in a Skill. The guide recommends using both together, with MCP supplying connectivity and Skills supplying procedural knowledge.